**We think an admin switched scanning off. Can my script ignore `fail` results?**

*Our deploy script uses the Plugins API on Claude Platform. It can't find a setting to confirm this, so can it skip the check?*

Only if you know for certain that content scanning is off, and that knowledge can't come from the Plugins API: none of its fields reports whether scanning is on. Without that certainty, treat a plugin version as blocked whenever its content scan has a result other than `pass` or `warn`.

If scanning really is off, a scan normally blocks nothing and you can go ahead with the version. The result stays stored, though. Should someone turn scanning on later, that stored result counts from then on.